An enablement lead tracking feature adoption changes several of her own Claude preferences as a test, then sees only some in her report.

In the Claude Compliance API feed, `GET /v1/compliance/activities`, a `claude_user_settings_updated` activity records that a user updated their personal settings, but only changes to these are recorded:

- `account_advisor_memory_enabled`
- `analysis_tool_enabled`
- `artifacts_enabled`
- `claude_code_pr_steward_enabled`
- `claude_code_pr_steward_instructions`
- `claude_code_workflows_enabled`
- `cli_op_permissions_enabled`
- `conversation_preferences`
- `cowork_global_instructions`
- `enabled_saffron` (memory, when saved for one organization)
- `google_calendar_integration_enabled`
- `mcp_tools_enabled`
- `past_chat_search_enabled` (when saved for one organization)
- `web_search_enabled`

A change to any setting outside this list isn't recorded, which explains her gaps. Older events may also list other settings, so her report should accept setting names beyond these fourteen.